**Q: I thought Convex MCP only gave Claude a read-only look at my schema. Can it do more, and how do I start it?**

It does more. According to the MCP reference in the Claude Code Setup plugin's claude-automation-recommender skill, Convex MCP lets Claude introspect the live Convex deployment, including tables, function specs, env vars and logs, and also execute queries and mutations against it. Start this Model Context Protocol server with:

```
npx convex mcp start
```

The reference names tools like `tables`, `function-spec`, `data`, `run-once-query`, `logs` and `env list/set/get`. Mutations and the `set` option for env vars both go beyond reading, and they act on the live deployment.